**Why a linked `.gitconfig` cannot be read in the sandbox**

If `.gitconfig` or `.cargo\config.toml` is a link into a `dotfiles` directory, sandboxed commands on Windows cannot read its target until it is added with `--include` on `srt-win profile grant`. A whole listed directory that links into the profile is different: with `.cargo` pointing at `dotfiles\.cargo`, the target is granted instead, whatever it holds, while exclusions under it stay denied. Every other junction, symbolic link or cloud-only placeholder directory is skipped, reported and never written through. These are the link rules of the profile read grant in the Anthropic Sandbox Runtime's Windows alpha.